A records clerk finds boxes of a brochure that the advisory firm stopped handing out a while ago. He needs to know how long the firm's copy must be kept and whether it can leave the office.

The SEC compliance checklist in Anthropic's Claude for Financial Advisors plugin gives the retention period under Rule 204-2, the SEC's books and records rule. The period is 5 years, counted from the end of the fiscal year of last use or dissemination, and the records stay in an easily accessible place. For the first 2 years, they are held in an appropriate office of the adviser.

The clerk therefore finds the fiscal year in which the brochure last went out and counts from that year's end. The checklist reflects the rules as of July 2026.